How capable Claude is and how hard it works in Claude Code are set by two dials, Anthropic says: the choice of model and the choice of effort level. Shaping Claude's behavior is a separate matter, handled by the seven instruction methods, such as CLAUDE.md files, rules, skills and hooks. Anthropic describes every one of those methods as a trade between context cost and authority.